The commercial half of a bid/no-bid judgment depends on a comparable, a similar earlier job whose actual cost is recorded on a closed work order. When a plant lacks cost history, no such job is available and that half drops out. Capability and dates are then the only things the recommendation scores on, and it must disclose this narrower basis. Claude for Manufacturing's `customer-inquiry-intake` skill gives Claude that rule for plants without cost history.